**`backoff(attempt, baseMs, maxMs)`**

`backoff` is the delay helper in the Zoom plugin's distributed meeting fallback architecture reference. It returns an exponential delay plus random jitter, in milliseconds. The exponential part doubles `baseMs` for each `attempt` and never exceeds `maxMs`. The jitter added on top stays below whichever is smaller, 250 ms or a quarter of the exponential delay.

```ts
function backoff(attempt: number, baseMs: number, maxMs: number) {
  const exp = Math.min(maxMs, baseMs * 2 ** attempt);
  const jitter = Math.floor(Math.random() * Math.min(250, exp / 4));
  return exp + jitter;
}
```